Tobias has stopped leading a logistics firm's warehouse planning team and moved into a specialist job at the same company. He can still generate reports about his former team's Claude usage, and the Primary Owner wants that ability ended today.

Tobias is a delegate for smart reports, the Claude Enterprise feature that shows how an organization uses Claude. Delegates are non-admins allowed to run these reports for chosen groups, departments, or cost centers. To remove one, the Primary Owner opens **Analytics > Smart reports**, clicks **Manage access**, finds the person's row, and clicks the "✕" (**Remove**) button. Access is removed right away, and a confirmation says the person can no longer run reports.

Only Owners, Primary Owners, and custom roles holding both the **Analytics** and **Identity & Access** permissions can do this. Other people don't see the **Manage access** button at all.